**A bare `mcp_toolset` entry and what it grants**

A bare `mcp_toolset`, one with neither `default_config` nor `configs`, gives a Claude Managed Agents (beta) agent every tool that the named Model Context Protocol (MCP) server exposes:

```json
{"type": "mcp_toolset", "mcp_server_name": "github"}
```

Availability and execution are separate matters. The toolset's permission policy defaults to `always_ask`, so user approval is required before each of those tools is called. Amazon Bedrock is the exception to remember: its default permission policy differs.